# Runbook: enabling quiet-turn reminders for a Claude Sonnet 5.5 agent

Use this procedure when long tool-calling turns on the Claude API stay quiet longer than your product allows. The harness is the application code that runs tools and assembles each request.

**Before you start**

1. Confirm the effort level. The known gain from reminders (updates come more often, the longest silences shrink, task quality shows no measurable change) holds for Claude Sonnet 5.5 at `high` effort with a tool for messaging the user.
2. Confirm that this tool exists. It lets the model show exact text mid-turn, for instance a code snippet or a question that needs an answer. The prompt should restrict it to such content. Declare it in the session's first request so that `tools` (`Tools` in C# and Go) stays the same afterward.

**During a turn**

3. Count consecutive tool-calling steps that deliver neither text nor a progress update to the user.
4. Once several have passed, five for example, append a one-turn reminder after the newest tool results, sent as a turn-scoped system message (a beta feature):

```text
The user hasn't heard from you in a while: say in a few words what you're doing, then continue.
```

5. If the user typed something during the same step, build the request in this order: the `tool_result` blocks, the user's words as a text block in that same user message, then the reminder in its own mid-conversation system message. Never merge the reminder and the user's words into one block.
6. Stop after two or three reminders if nothing changes. Claude Sonnet 5.5 can take frequent harness text after tool results for prompt injection.

**On later requests**

7. Keep every reminder in the history, which preserves the prompt cache and preserved thinking.